Financial work that goes before clients and committees has to hold up there. The Claude Marketplace listing for one financial services AI platform addresses this need with the claim that "Every answer traces to its exact source". That platform is Hebbia, which runs its analysis on Claude, and the capability is named "Sources and audit".